A freelancer wiring a GitHub Actions pipeline for a bike-rental booking site has just finished the login setup for the Claude API. He looks at the response from trading GitHub's token for an Anthropic one and wants to know whether it worked. This trade is the Workload Identity Federation (WIF) token exchange, in which a signed GitHub identity token is swapped for a short-lived Anthropic access token.

A successful exchange returns two values that he can check. The `access_token` starts with `sk-ant-oat01-`, and it is the credential that the CI job uses to call the Claude API. The `expires_in` value is given in seconds. A denied exchange looks different: it returns a `401` `authentication_error` with the message `Authentication failed`. Seeing the `sk-ant-oat01-` prefix on `access_token` confirms that the exchange succeeded.